**Getting schema-conforming JSON for a tool call from Claude**

Application code that parses a tool call, for example a weather lookup with `location` and `unit` parameters, depends on the JSON having the expected shape. You state that shape as a JSON schema in the input parameters of the Claude API request. To have the model's JSON output follow the provided schema, Claude's tool use feature offers a setting known as "strict" mode.